After two years of drafting grant applications with ChatGPT, a fundraiser at a small theatre is trying Claude. He dreads explaining his habits all over again: short paragraphs, British spelling, no exclamation marks.

The Claude marketplace listing for the Configure Memory plugin speaks to this case. It says a user can bring memories and preferences over from ChatGPT and other assistants, and that Claude then knows how the user likes to work from the first conversation. This is possible because Configure keeps one memory that goes with its owner between assistants. The fundraiser would bring his existing memories in while setting up his account on configure.dev, since that import does not run through Claude, and he would add the plugin with the "Add to Claude" button on its listing.